An assertion that checks only whether a name appears in a skill's output cannot tell a correct document from an invented one, since a hallucinated document mentioning that name would pass as well. Such assertions test presence but not correctness. This weakness, shown with the name 'John Smith', is the example that skill-creator, a plugin in Anthropic's anthropics/claude-plugins-official repository, uses in its `grading.json` schema to illustrate the grader's optional `eval_feedback` field.